**Sensitivity labels enabled for SharePoint and OneDrive files**

Enabling sensitivity labels for SharePoint and OneDrive files is a Microsoft Purview setting that matters to Claude Desktop's local Microsoft 365 connector. An administrator should check it when a file ought to carry a label from the connector's `sensitivityLabels` block list, yet the file's `read_sensitivity_labels_observed` line in the connector's log, `mcp-server-office365-builtin.log`, shows no label.